Sofia is writing a report that turns each plugin's install rule into a friendly label for managers. Her lookup table throws an error on some rows, and she isn't sure which values to expect.

The field she is mapping is `organization_installation_preference` on the Plugin object of the Plugins API, which is available to Claude Enterprise organizations only. It names four values: `required`, `auto_install`, `available` and `not_available`.

Her code needs two more branches. A value the API does not yet name is returned as stored, so an unfamiliar string can arrive and should be printed as it is rather than rejected. The field is also null for a member-owned Plugin, one that lives in a member's personal plugin marketplace, because such a Plugin has shares instead of an organization-wide installation setting.